The StackHawk HawkScan plugin for Claude Code handles both the setup and the execution of HawkScan scans, which are DAST (dynamic application security testing) scans. For setup, its Claude marketplace listing says that it generates `stackhawk.yml` configuration files. For execution, the listing names two routes: the plugin runs scans via the CLI (command-line interface) or via Docker.